A finance analyst tracks how much his company's teams consume on Claude Enterprise. A colleague in marketing mentions that she would like Claude to look up information online and open the pages that are linked, and he asks whether that activity shows up in the consumption he monitors.

The feature she is describing is web search, which lets Claude search the web and read linked pages. Anthropic's Claude changelog entry of December 16, 2026 states that search results count toward usage, so he should include them in his tracking.

Timing matters for his planning too. Anthropic announced that web search would turn on by default on January 15, 2027 for existing Enterprise organizations that haven't saved a setting for it. Organizations with HIPAA or CMEK, and those on K-12 programs, aren't affected.